**I assumed the "Escalation Check" part of a `/legal-response` draft only has something to say when there's a problem. Is that right?**

No. In the output format of the `/legal-response` skill in Anthropic's Legal Productivity Plugin, the "Escalation Check" section has content in either case. An escalation trigger is a characteristic of a matter that means a templated reply should not be used, such as an inquiry from a regulator, potential criminal liability or likely media attention. When none is found, the section confirms that no escalation triggers were detected. When some are found, it lists the flagged triggers along with recommendations. The placeholder in the format reads: "Confirmation that no escalation triggers were detected, OR flagged triggers with recommendations".